For a case at the trial phase, the `/claim-chart` skill in Anthropic's claude-for-legal repository frames its civil element chart as an order of proof. The chart maps each element of a cause of action or defense to evidence, and the trial framing asks which witness proves element 1, which exhibit proves element 2, who authenticates, and what the foundation is. In the skill's words, "The chart becomes the trial outline."